**As a solo Defense Access holder, if API keys go away, how do Claude Code and my scripts authenticate?**

For an individual's Defense Access grant in Anthropic's Cyber Verification Program (CVP), static or long-lived credentials, API keys included, must not be used to access the model by December 15, 2026, the Cutoff Date. The alternative depends on how you reach the model. Claude Code, Claude Console, and claude.ai authenticate through OAuth, so those products don't depend on a static key. Programmatic access for workloads, such as your scripts, must use Workload Identity Federation where that access is offered. Before the Cutoff Date, one API key is permitted under specific conditions for storage, sharing, and 7-day replacement.